Making Claude more accessible for growing teams was the reason Anthropic gave for a price cut announced on January 28, 2026. Prices went down, and premium seats gained an annual discount, which was new for that seat type. Anthropic said in the announcement that the changes were "available now." The product concerned was the Claude Team plan, and the post describing the changes was titled "Updates to Claude Team."